**Does the Beautiful.ai plugin look at its own slides, or am I on my own for catching visual problems?**

It does look at them, by the account in its Claude marketplace listing. The listing's words are: "It checks how each slide renders and fixes what looks wrong." Two steps are described there. First the Beautiful.ai plugin examines the rendered appearance of every slide, meaning how the slide actually displays. Then it corrects the things that appear off. This is the listing's own claim about the plugin, and it doesn't spell out which kinds of visual problems get caught.